Picture three test runs going in the background of a Python async tool loop for the Claude Messages API, two of which are done by the time the loop looks. Anthropic's example returns a `tool_result` for both finished calls, stops tracking them, and leaves the third running. If none finishes before the timeout, the returned list is empty. The function that behaves this way is `take_finished(seconds)`, and its first line does the blocking:

```python
def take_finished(seconds: float) -> list[ToolResultBlockParam]:
    futures.wait(running.values(), timeout=seconds, return_when=futures.FIRST_COMPLETED)
```